**The `cached` MCP server status in Claude Code**

`cached` is a status that a remote HTTP or SSE Model Context Protocol (MCP) server you've used before can show in `/mcp`, including the server's menu there, and in the `/plugin` manager. It looks like this:

```
cached 2h ago · connects on first use · 5 tools
```

It means Claude Code read the server's tool list from its discovery cache, which a previous session saved, so the tools are available from your first message. Both the cache and the status require Claude Code v2.1.221 or later.